`client.skills.list()`, called with no arguments in the Claude Python SDK, yields every Agent Skill the workspace can use: Anthropic's pre-built Skills and your custom ones together. Each item exposes `id`, `display_name` and `source.type`. Passing the `source` parameter narrows the results by skill type, and `source="custom"` keeps only custom Skills.

```python
client = anthropic.Anthropic()

for skill in client.skills.list():
    print(skill.id, skill.display_name, skill.source.type)

custom_skills = client.skills.list(source="custom")
```